Montana is listed separately from other US states in the hiring-review skill of Anthropic's employment-legal plugin (anthropics/claude-for-legal). At-will employment, under which either party can terminate without cause or notice subject to statutory exceptions, is the default in most states according to the skill. Montana, it says, is not at-will, because the state's Wrongful Discharge from Employment Act requires cause for termination after probation.